The steps around attaching a customer-managed key (CMEK) to a Claude Console workspace depend on who owns the storage. With Anthropic-managed storage, nothing is left to do after the key is attached. A workspace that will use customer-owned storage has a prerequisite that comes ahead of the key: the organization needs a connected storage destination, which you add under **Storage destinations**.